**Deployment groups do not limit Bedrock spend**

Deploying the Claude for M365 manifest to a small group controls who receives that manifest, not who can assume the AWS role on the Bedrock direct path. A tenant user outside that group who knows the role ARN (not a secret) can still run Claude models on the organization's AWS bill. The risk is model spend, with no data access, because the setup wizard's role holds only `bedrock:InvokeModel` and `bedrock:InvokeModelWithResponseStream`. The cause is the role's trust policy: it accepts every ID token issued in the tenant for the add-in's application ID, and Microsoft Entra ID opens applications to all tenant users by default.